A real estate document platform wants its internal dashboard to show whether Anthropic has approved each brokerage for added safeguards. Staff currently guess from the Claude Console, which displays nothing for an approval.

The status of Enterprise Frontier Safeguards (EFS) on Claude Platform lives on the brokerage's user profile. Retrieve it with `GET /v1/user_profiles/{id}` and read `programs.efs`, spelled `Programs.Efs` in the C# and Go SDKs. With the Python SDK, where `profile_id` is the stored user profile ID:

```python
client = anthropic.Anthropic()

profile = client.user_profiles.retrieve(profile_id)

print(profile.programs)
```

The dashboard can then display `programs.efs.status`. It must also handle an empty value: when `programs.efs` is `null`, the brokerage has no EFS status. That value appears as `None` in Python and Rust, `nil` in Ruby, and `Optional.empty()` in Java.